# Questions and answers: webhooks in the MCP Events extension

These answers reflect SEP-3415, the Final proposal (created 2026-10-05) for the Model Context Protocol's Events extension. It is a historical record of the accepted design, and the current specification is the authority on present requirements.

**What does webhook delivery offer?**
It gives low latency with no held connection. The client registers an `https` callback URL through `events/subscribe`, and the server POSTs signed events to it under a TTL that the client refreshes.

**What does each side need?**
The server has to make outbound HTTP requests. The client has to expose a reachable endpoint, either itself or through a proxy acting for it.

**Could webhooks replace the other two modes?**
They could not, because a client behind NAT cannot receive them. The other modes have gaps too: push (`events/stream`) is unavailable from a serverless server, and poll (`events/poll`) should be avoided by clients sensitive to battery or cost.

**If proxies can receive webhooks, why not standardize one mode and let proxies convert?**
That option was considered and rejected. Most deployments would not fit whichever mode was picked, and each of them would be forced to run an always-on, trusted intermediary holding cursors and webhook secrets.

**Are there HTTP-level names I should not reuse for something else?**
Two are reserved for the Events extension: the header `X-MCP-Subscription-Id` and the well-known path `/.well-known/mcp-webhook-receiver.json`.